Written confirmation from Anthropic is the only thing that lets a parent company's match cover its related entities. Without it, you look up every subsidiary, government agency, or other legal entity among your customers separately when deciding who qualifies for zero data retention (ZDR) on Claude Platform. The domain to look up is the company's primary one, and a personal email domain like `gmail.com` is ignored. Both rules apply whenever you match customers against the eligibility list.